An engineer who asks "how often has Anthropic assumed our roles?" can answer from the account's own logs, since every such assumption is recorded there. The roles in question are the ones you create to give Anthropic access to an Amazon S3 bucket used as customer-owned storage in the Enterprise Frontier Safeguards (EFS) beta. The service that holds the record is AWS CloudTrail.